**When the built-in browser is restricted in Claude Desktop on 3P**

The built-in browser in Claude Desktop on 3P (third-party deployments) becomes limited as soon as the administrator's egress host list contains a plain entry for anything but `*`, such as `{"host": "*.corp.com"}`. A list with no entries at all restricts it as well. An administrator tracing such a limit should check the managed-configuration key that holds this list, `allowedEgressHosts`.